Progress updates, Claude's short notes between tool calls, share one beta model list on five platforms: the Claude API, both Claude Models on Google Cloud offerings (Anthropic managed and Google managed), Microsoft Foundry (hosted on Anthropic), and Amazon Bedrock (bedrock-runtime). The list covers Claude Fable 5.2, Claude Mythos 5.2, Claude Fable 5.1, Claude Mythos 5.1, Claude Fable 5, Claude Opus 5.6, Claude Opus 5.5, Claude Sonnet 5.6 and Claude Sonnet 5.5. Support is through the Messages API.